Nadia runs a dog-grooming business and knows what she wants to calculate but never remembers formula syntax. One cell in her bookings sheet also shows an error.

In Claude Sheets, the spreadsheet built into Claude (beta on Pro, Max, Ultra, Team, and Enterprise plans), anyone who can edit a sheet can handle both without the chat. Nadia types = in a cell, describes the calculation in plain words, and selects "Write this formula." She then selects "Keep" or "Discard" on the result. For something simple, the formula may appear right away for her to select:

```
=sum B2 to B5
```

For the error, she selects that cell, chooses "Fix with Claude," and again keeps or discards the fix. If "Ask Claude to fix" appears instead, it opens the chat. Claude's work counts toward usage limits.